Proxymail Qa is the connector included in Proxy Mail QA, a Claude marketplace plugin that provides test inboxes for an app's sign-up, login-code, magic-link and password-reset emails. The connector connects to `api.proxymail.qa`. Its name is written differently from the plugin's: "Proxymail Qa" for the connector and "Proxy Mail QA" for the plugin that contains it.